"Why does Claude have two reviewers now?" Noor asked after packaging her project's setup as `my-plugin` and loading it in Claude Code. Her old `/deploy` command still worked too, though she had expected the packaged copy to replace it.

This is what happens after copying a `.claude/` setup into a Claude Code plugin. As long as the original skills and agents remain under `.claude/`, they stay loaded alongside the plugin's copies, which carry the `my-plugin:` prefix. Both `/deploy` and `/my-plugin:deploy` work, and Claude sees `reviewer` and `my-plugin:reviewer` as two subagents.

Removing the duplicates means deleting the originals, which Noor should do only once the plugin loads without the `--plugin-dir` flag. She keeps agent files that set `permissionMode`, `hooks`, `mcpServers` or `initialPrompt`, and she skips the cleanup if she also works where a repository plugin doesn't load.